**Field list, please: messages and blocks from the Compliance API local session messages endpoint.**

Every message in a transcript of a session run on a user's machine carries `role` (`user` or `assistant`), `model`, `provenance` and a `content` array. That array holds three block types:

- A `text` block has `text` and `truncated`.
- A `tool_use` block has `id`, `name`, `input` and `truncated`, with `input` as a JSON-encoded string.
- A `tool_result` block has `tool_use_id`, `name`, `is_error`, `truncated` and its own `content` array of `text` entries.

Any other block type is swapped for a placeholder of the form `[<block type> content not shown]`, so an image reads `[image content not shown]`. The endpoint is available to Claude Enterprise organizations and needs the `read:compliance_user_data` scope.